A plugin marketplace at a local path, a URL, or a GitHub repository can be added from inside the Claude Code VS Code extension. The same place refreshes a marketplace's plugin list (refresh icon) or removes the marketplace (trash icon), and a removal may uninstall the plugins that its confirmation prompt names, so read that prompt first. To get there, type `/plugins` in the prompt box and open the **Marketplaces** tab.